**Your worker decides the agent's software**

The worker, the program you run to carry out bash and file tool calls, sets what software an agent can use in a Claude Managed Agents (beta) self-hosted sandbox. The sandbox has whatever your worker provides. Anthropic's cloud sandbox comes with common languages, databases, and utilities already installed, but those preinstalled runtimes and packages are not supplied when you host the sandbox yourself.